While correcting a two-line mistake in an exercise, a backend developer noticed that her editor had reformatted every file she opened. Her change now touched hundreds of lines, and she wondered whether to submit it all together.

The contributing guidelines for the Bedrock edition of Anthropic's Prompt Engineering Interactive Tutorial advise against that. In the step about modifying the source, they ask contributors to focus on the specific change they are contributing. Their stated reason is practical: "If you also reformat all the code, it will be hard for us to focus on your change." For the developer, this means undoing the formatting edits and sending a pull request that contains only the two corrected lines, so the maintainers can see the fix without digging through unrelated differences.